Nobody touched the client code at a crop-insurance startup, yet its nightly job that manages agent environments and skills is now refused. The one change is that operations moved the agent server back to version 0.17.

The cause is a beta header. Self-hosted Claude Managed Agents releases 0.17 and earlier refuse the `self-hosted-2026-12-01` beta on environment requests and skill requests. The startup's client attaches this header to every call:

```
anthropic-beta: managed-agents-2026-04-01,self-hosted-2026-12-01
```

The team began sending the second value to add a `wag` credential, the vault credential for workload authorization grants, a beta feature that gets each agent its own OAuth access token. When giving an agent access, only that credential request needs `self-hosted-2026-12-01`, and release 0.17 has no grants at all. After a rollback to 0.17 or earlier, have every API client stop sending `self-hosted-2026-12-01`.